The newly hired head of IT at a marketing agency inherits a Claude deployment that someone else configured. He wants to know whether the settings match what the vendor recommends, and he'd like something he can hand to the partners at Monday's meeting.

The security center does both. Anthropic announced on December 9, 2026 that it was generally available for Claude Enterprise customers. It compares an organization's settings for Claude Enterprise with Anthropic's configuration best practices. Inside it, he can see the status of each control. Some controls are ones that Claude can't check, and for those he can record attestations, meaning his organization's own statements about those controls. For the meeting, he can download a PDF report from the security center.